Professor review is always required before a law school clinic files anything in court, and a banner on the drafted status report says so. Caption format, local status report requirements and service requirements must also be checked against the court's current rules, which a `[VERIFY]` note points out. The draft itself follows local rules, with a caption, a signature block showing the student attorney under the professor's supervision, and a certificate of service when filed. These features belong to the court mode of the `status` skill in the legal-clinic plugin of Anthropic's anthropics/claude-for-legal repository.